To sync the Claude API resources for a sailing club's race-results site, Anouk wrote a shell loop that visits each file in turn. The loop missed the newest folder, so the nightly review job was never created. Her project has six files:

```text
agents/reviewer.md
agents/lead.md
skills/pr-summary/SKILL.md
environments/cloud.yaml
memory_stores/review-notes.yaml
deployments/nightly.md
```

The `ant apply` CLI command accepts a directory, so one run from the repository root replaces the loop:

```bash
ant apply .
```

Files that refer to each other by path are created in dependency order. Afterwards the lockfile, `claude-lock.json`, has an entry for every file in the project, and she commits it so that later runs update the same resources. `ant apply` needs CLI version 1.30.0 or later, or 1.40.0 or later if `agents/lead.md` lists `./reviewer.md` under `multiagent.subagents.predefined_agents`.